After updating a workspace's rate-limit overrides on the Claude API, a caller gets back the affected group's entry, already reflecting the request. In the example response, `group` holds `id`, `display_name` and a `type` such as `model_group`. Each item in `limits` has `org_limit`, `type`, `value` and a `source` such as `{"type": "workspace"}`. The remaining fields are `models`, `rate_limit_id`, `workspace_id` and `type: "workspace_rate_limit"`. The shape matches what `GET /v1/organizations/workspaces/{workspace_id}/rate_limits` returns. This is the `BetaWorkspaceRateLimit` object of the beta Set Workspace Rate Limits endpoint.